Hiro, a contractor managing Macs for a small law office, needs a runbook a junior colleague can follow. The paralegals have standard accounts and get an administrator prompt whenever Claude Desktop updates, because the office's third-party (3P) deployment was installed from the `.dmg`.

Deploying the Claude Desktop `.pkg` over the earlier install fixes this, in three steps:

1. Send a `GET` request to `https://claude.ai/api/desktop/darwin/universal/pkg/latest/redirect` without following the redirect, and read the version number in the `Location` header.
2. Wait until that version is 7.37095.0 or later and at least as new as the app on the Mac.
3. Deploy the `.pkg` with the office's MDM (mobile device management) tool, without repackaging it, while Claude Desktop isn't running.

The second step matters because macOS leaves a newer app unchanged and still reports a successful install. On Macs that several people use, macOS can still prompt afterward.